# Comparison: chat artifacts and Claude Docs documents in the Compliance API

Claude Enterprise organizations retrieve these two kinds of claude.ai document in different ways.

| | Artifact in a message's `artifacts` array | Claude Docs document |
| --- | --- | --- |
| Found through | Get chat messages | List code artifacts, with `artifact_type` of `claude_docs` |
| Versions | A new `version_id` for each revision | `versions` is empty and `published_version_id` is `null` |
| Identifier to download | `version_id`, not the stable `id` | The artifact's ID |
| Response | JSON object | ZIP archive |

**Chat artifacts.** Download artifact content answers with JSON, unlike the binary stream used for files. The `content` field contains precisely the text of the requested version, while `title` and `artifact_type` describe the artifact. An artifact revised over several assistant turns needs one request per `version_id` to collect each version's text. To check a result, use `size_bytes` and `md5` from Get artifact metadata. Both are computed over the version's text encoded as UTF-8, so they correspond to the `content` value and not to the full response body.

**Claude Docs.** Downloading these documents is in beta and yields the current text:

```bash
curl --fail-with-body -sS \
  "https://api.anthropic.com/v1/compliance/apps/code/artifacts/$ARTIFACT_ID/content?multi_file_format=zip" \
  -H "x-api-key: $ANTHROPIC_COMPLIANCE_ACCESS_KEY" \
  -H "anthropic-version: 2026-10-21" \
  --output "document.zip"
```

Inside the archive, each tab that holds text becomes one Word (.docx) file. The archive omits the document's edit history, its comments and its uploaded files.